Since yesterday, Ben, a restaurant group's operations manager, has been working through supply costs with Claude in one long thread. This morning an admin announced that Claude can now query the company warehouse. A coworker's fresh thread is already using it, yet Ben's ongoing conversation carries on as before.

Claude Tag treats the two cases differently. New threads pick up a newly added Snowflake connector on their own. In a thread that already exists, the user asks Claude to use the service by name. Ben can stay in his conversation and write:

```text
@Claude use Snowflake to look up last month's supply costs by restaurant
```

He could also start a new thread instead. Either way, he needs to be in a channel where the Snowflake connector is on.